**Questions and answers: how Optiver chooses and adopts Claude models**

*Was Claude Code the first AI coding tool at Optiver?*
It was not. Engineers at the trading firm had used AI coding tools for 2 years before a step change came in late 2025. In Anthropic's case study, Head of Platform Engineering Pat Cooney calls Claude Code "an adoption moment that we hadn't seen before, even with the existing coding agents that we had."

*What did Optiver see as the difference?*
The case study names consistency. CTO Lance Braunstein, who did not cite a particular model version, said: "Plenty of models can do any individual step in this pipeline. Far fewer will do fifteen steps in sequence and still be right at the end, and that's what long-horizon engineering work demands."

*Does the firm want a model to guess when it is unsure?*
Optiver prefers output that flags uncertainty to a plausible guess. In exchange connectivity, the software linking its systems to exchanges, a mistake that gets past review reaches the market.

*How does a new model enter use?*
It first runs against a fixed evaluation suite, and work moves to it only afterward. Access to Claude goes through Optiver's model gateway, within infrastructure the firm already governs.

*Which models handled the harder connectivity components?*
In September the team used Claude Code with Claude Fable 5, Fable 5.1 and Opus 5.5, plus skills from Optiver's internal AI platform, Agent Workbench. Claude found bugs, read exchanges' developer documentation and reduced manual testing. Of these models, the case study describes Fable as the clearest step up: infrastructure problems during testing did not stop it, and it followed the team's skills without the heavy harness needed in an earlier May pilot on Claude Opus 4.6 and Opus 4.7.